The customer-managed encryption key (CMEK) attached to a workspace on Claude Platform on AWS stays with that workspace for good. There is no way to remove it, and no way to replace it with a different AWS KMS key. Deleting the key in AWS KMS is the more serious risk: Anthropic can't recover the data that a deleted key protects. Confirm the key and the workspace before attaching.